The founder of a small language-learning company set a spending cap months ago. This month's bill is higher than he expected, and no warning email reached him.

The Claude Compliance API's activity feed records changes to org-level spend limits. `platform_spend_limit_created` marks a new fixed-dollar limit, and `platform_spend_limit_deleted` marks a removed limit. `platform_spend_limit_updated` covers three cases: the amount was changed, the limit was snoozed, or its snooze was removed. For the missing email, `platform_spend_limit_alert_emails_updated` records updates to the alert email addresses and role targets. Purchases of prepaid credits for the organization appear as `platform_prepaid_credits_purchased`.

He filters with `activity_types[]` on the changes that could explain both symptoms:

```http
GET /v1/compliance/activities?activity_types[]=platform_spend_limit_updated&activity_types[]=platform_spend_limit_deleted&activity_types[]=platform_spend_limit_alert_emails_updated
```

A `platform_spend_limit_updated` entry does not always mean a new amount, since a snooze produces the same type.